Three to ten times the tokens (3-10x) is the typical price Anthropic measured when a task was handled by several agents instead of one, comparing equivalent tasks. Context has to be duplicated for each agent, the agents exchange messages to coordinate, and results get summarized at handoffs, which together account for the overhead. The figure comes from Anthropic's own testing of multi-agent implementations against single-agent approaches and was published on January 23, 2026 in "Building multi-agent systems: When and how to use them."